**The Skills API is out of beta**

The Skills API manages custom skill definitions, the skills that your organization creates for its agents. It has left beta, and requests to it need no beta header. It is separate from agent creation in Claude Managed Agents, which uses the beta header `managed-agents-2026-04-01`. An application that both manages custom skills and creates agents therefore makes calls of two kinds, and only the agent-creation calls use that header.